To take a table of usage and estimated spend by member, product, or model out of the Claude government organization admin portal for reporting, an organization owner can save it as a file of no more than 50,000 rows. The place to do so is the **Breakdown** tab of the **Analytics** page, which is in beta: click **Download CSV**.